**Q: I'm new to advising and want to try the client-review skill from Anthropic's meeting-prep-agent plugin. What information about the client does it start from?**

The first step of the skill, Client Context, tells Claude to gather or look up six things. They are the client name and household members; the account types, such as taxable, IRA, Roth, 401(k) or trust; total AUM (assets under management) across accounts; the Investment Policy Statement (IPS), with its target allocation, risk tolerance and constraints; the client's life stage; and the last meeting date with any outstanding action items. The skill names four life stages: accumulation, pre-retirement, retirement and legacy. It lives in the anthropics/financial-services repository on GitHub.